Leave out any extra text, and leave the `tools` array unchanged, when you answer a Claude API response in which a server tool call is still unfinished. The user message should hold the client tools' `tool_result` blocks and nothing more, and the server tool's result then comes in a later response. You can recognize the situation by its two blocks: a client `tool_use` block, and a `server_tool_use` block that has no result block.